`BetaDeletedRBACGroup` is the object returned by the Claude API's Delete RBAC Group endpoint. The endpoint, `DELETE /v1/organizations/rbac_groups/{rbac_group_id}`, is documented in the beta section of the Claude API reference and is available only to Claude Enterprise organizations. In the example of a successful HTTP 200 response, the returned JSON has the keys `id`, `rbac_group_id` and `type`, with `type` set to `"rbac_group_deleted"`.